`CLAUDE_CODE_ATTRIBUTION_HEADER=0` removes the attribution block from Claude Code sessions. Version 2.1.299 added a field to that block in sessions that run behind a Claude apps gateway. The same release added support for turning the block off in Claude Desktop's Code tab, where the setting goes in the `env` of a Claude apps gateway's `code` policy:

```
CLAUDE_CODE_ATTRIBUTION_HEADER=0
```